**Q: Can someone show a complete custom tool for the Python Claude Agent SDK? I'm unsure what the function should return. A plain string?**

Return a dictionary with a `content` list, and put your text inside a block of type `"text"`. This is the pattern used by the guided demo in Anthropic's agent-sdk-workshop repository:

```python
@tool(
    "search_company_news",
    "Search recent news coverage about...",
    {"company": str, "topic": str},
)
async def search_company_news(args: dict) -> dict:
    # your logic here
    return {"content": [{"type": "text", "text": "..."}]}
```

The decorator supplies the tool's name, description and input schema. The function is `async`, takes a single `args` dictionary and returns a dictionary. Its body can run whatever logic you need, such as reading a database or calling an API.